**nvflare-convert-lightning**

`nvflare-convert-lightning` is a skill included in the NVIDIA FLARE plugin in the Claude marketplace. It takes existing PyTorch Lightning training code and converts it into an NVFLARE (NVIDIA FLARE) federated job. According to the skill's description, the conversion relies on the Lightning Client API patch, local validation, and job export.